**I want our `github` MCP server to be the only one that loads in Claude Code across the company. Does that mean nobody can add servers at all?**

Users can still add MCP servers of their own, but a server they add loads only if it matches the managed allowlist. Put both keys in `managed-settings.json`:

```json
{
  "allowManagedMcpServersOnly": true,
  "allowedMcpServers": [
    { "serverName": "github" }
  ]
}
```

The first key makes Claude Code read the allowlist from managed settings alone and ignore any in user, project or local settings. The second allows just the server named `github`. Be aware that some servers, such as `managedMcpServers` entries, skip the allowlist, and that users can still block servers through `deniedMcpServers` in their user settings.